Ten days after subscribing to a paid Claude plan, a bookkeeper in Lisbon decides it isn't what he needs and asks whether it's too late to get money back. Because he's in the European Economic Area, he may receive a refund within 14 days of purchase. The same applies to Claude customers in the United Kingdom.

The amount is prorated according to his use, so having used Claude during those ten days affects how much is returned. He should look in his Claude Settings, where the refund option may be available. The 14-day window counts from the purchase, which leaves him four days to act. This provision is specific to the EEA and the UK; Claude plan payments are otherwise non-refundable except as Anthropic's Consumer Terms of Service provide or the law requires.